**Q: I read that always-on Claude models never take a thinking token budget. Now I have Claude Mythos Preview, and `disabled` gives a 400. Is adaptive my only choice?**

Claude Mythos Preview is the exception to what you read. Its thinking is always on, so the Claude API refuses `thinking: {"type": "disabled"}` with this 400:

```text
"thinking.type.disabled" is not supported for this model. Thinking defaults to adaptive mode when not specified; use "thinking.type.enabled" with "budget_tokens" for extended thinking.
```

The simple fix is to omit the `thinking` field, which gives you adaptive mode by default. But Claude Mythos Preview is also the only always-on model that accepts extended thinking, the mode you select with type `enabled` and a `budget_tokens` value. Don't reuse that configuration on other always-on models, since none of them accept it.